**Two-stub files and one-stub files in the Research Desk solutions: a comparison**

Anthropic's Research Desk workshop (GitHub repository anthropics/cwc-workshops) has participants build an equity research desk on Claude Managed Agents by filling in numbered stubs marked `TODO(workshop-N)`. The stubs are not spread one per file, and the difference matters when looking up a finished version among the workshop's solutions. The table sets the two files that cover a pair of TODOs beside two of the files that cover a single one.

| File | TODO numbers | What it contains |
|---|---|---|
| `src/lib/orchestrator.ts` | 1 and 7 | the `user.message` send and the dispatch handler |
| `src/lib/provision.ts` | 3 and 4 | the analyst coordinator and the `dispatch_analysts` tool |
| `src/app/api/desk/stream/route.ts` | 2 | the SSE (server-sent events) event-stream proxy |
| `src/lib/analysis.ts` | 5 | the memory-store mount on analyst sessions |

The two paired files differ in their numbering. In `src/lib/provision.ts` the numbers are consecutive, 3 and 4, whereas `src/lib/orchestrator.ts` joins two distant numbers, 1 and 7. Both touch dispatch, the mechanism by which the desk's head of research sends out one filing analyst per ticker through a custom tool fulfilled by the app's own server. The `dispatch_analysts` tool is in the provisioning file, and the dispatch handler is in the orchestrator file.

Each single-stub file in the table has one job. The route file at `src/app/api/desk/stream/route.ts` proxies the event stream for TODO 2. For TODO 5, `src/lib/analysis.ts` mounts the memory store, the shared place where analysts write what they learned, on analyst sessions.